**Q: Where does Claude for Financial Advisors get holdings, custody and performance data?**

Five connectors listed in the README of Anthropic's Claude for Financial Advisors plugin cover that ground. Schwab supplies custodial data: accounts, balances, positions and their lots, transactions and alerts. Addepar gives governed access to portfolio data, analytics and workflows across public and private markets. Envestnet Tamarac brings portfolio and performance reporting, including reconciliation status. Orion Advisor Solutions brings reporting from Orion Connect and client records from Redtail CRM. Black Diamond lets advisors spot clients out of tolerance, surface tax loss harvesting opportunities, and generate client reports, tasks and rebalance sessions with the advisor's approval.